**Troubleshooting: 400 errors around `prefix_mismatch_behavior`**

These entries cover the Claude API's prefix check, which verifies that `system`, `tools`, and earlier messages haven't changed since a model with preserved thinking, such as Claude Opus 5.6, produced a thinking block. The setting `thinking.block_binding.prefix_mismatch_behavior` needs the beta header `thinking-binding-controls-2026-08-01`.

**One request with `"drop_block"` worked, and the next failed again.** The setting governs only the request it is sent on. The blocks stay invalid on each later request that includes them for as long as the change remains, and Claude Opus 5.6 returns a 400 error when the setting is absent. Send `"drop_block"` on that conversation's later requests too.

**The 400 error began when thinking was turned off.** No model accepts the setting with thinking `"disabled"` or `"between_tools"`. Remove it from those requests.

**The setting is `"error"` and the response names a block.** This is the intended result. The API rejects the request and identifies the first invalid block, so look for a change in the content before it.

**You suspect a parameter change.** Rule it out. A new `max_tokens`, `effort`, `tool_choice`, `metadata`, `model`, or `thinking.display` value doesn't fail the prefix check, which looks only at `system`, `tools`, and messages.

**You suspect your JSON library.** Reordered keys and different formatting aren't the cause, because the comparison is made on parsed JSON. Check instead for an edited, inserted, moved, or deleted earlier message, or a thinking block left out between two others.